**Hooks in the Kemory Plugin**

The Kemory Plugin, a Claude marketplace plugin for persistent cross-session memory, uses six hooks, each of which runs at a particular moment. PreToolUse runs before a tool call, and PostToolUse runs after one. SessionStart runs when a session starts, and SessionEnd runs when it ends. Stop runs when Claude finishes responding. UserPromptSubmit runs when a prompt is submitted.